**Am I right that the bad actor ranking in Claude for Manufacturing gives two orderings of the machines instead of one?**

Yes. Bad actor mode is the batch mode of the plugin's breakdown-diagnosis skill, and it ranks a plant's assets by the harm they do over time. It tells Claude always to rank both ways: by total downtime minutes and by failure frequency.

The stated reason is that the two orderings identify different problems, and those problems have different fixes. The plugin's `daily-production-report` skill ranks its downtime log in the same two ways, and for the same reason.